"What did we hold on the last day of March?" A founder types this to Claude while preparing an investor update. She says nothing about snapshots or stored data; she simply wants the numbers for that day.

With the tres-report-advisor skill from the TRES Finance plugin for Claude Code, Claude is instructed to make Asset Balances with Time Capsule (`HISTORICAL_BALANCE`) the default answer in this case. The default applies when a user wants historical balances and has no specific need for commit-based data, meaning the exact data collected in a saved snapshot. Time Capsule rebuilds balances for a past date without any prior commit, so it works even if no snapshot was taken on March 31. Had the founder needed the data exactly as collected then, Asset Balances - Archives (`ARCHIVED_BALANCES`) would be the fit.